While writing a TypeScript client, Mei typed every incoming mid-call server request as `any` because she wasn't sure which kinds could appear.

The TypeScript schema in the Model Context Protocol (MCP) proposal SEP-2322 (Multi Round-Trip Requests, created 2026-02-03) lists three request kinds and three matching result kinds, covering sampling, elicitation and listing roots:

```typescript
export type InputRequest =
  CreateMessageRequest | ElicitRequest | ListRootsRequest;

export interface InputRequests {
  [key: string]: InputRequest;
}

export type InputResponse =
  CreateMessageResult | ElicitResult | ListRootsResult;

export interface InputResponses {
  [key: string]: InputResponse;
}
```

Mei can replace `any` with `InputRequest` for what the server sends and `InputResponse` for what her client returns. Both collections are maps keyed by strings. SEP-2322 is Final and preserved as a historical record that omits later protocol changes, so she should check these types against the current MCP specification.